**Q: I've built plenty of Zoom integrations, but never one that serves agents too. What does the full hybrid layout look like?**

Pattern C, the hybrid enterprise AI architecture, is the layout given in the "APIs vs MCP Routing" guide of the partner-built Zoom plugin for Claude, in Anthropic's `knowledge-work-plugins` repository. It divides the work among the plugin's skills in three steps:

1. `zoom-rest-api` handles provisioning, policy/configuration, and scheduled ingestion jobs.
2. Either `zoom-webhooks` or `zoom-websockets` handles event ingestion.
3. `zoom-mcp` exposes curated higher-level tools for AI Companion or external agents.

The agent-facing piece is the third step, while provisioning, configuration and scheduled jobs remain on the REST side.